A developer of a warehouse inventory assistant moved the company's tool server to a new address and updated the agent's configuration. The stored login for that server still lists the old address. Both resources carry similar names, so she expected them to stay linked.

Names play no part in the pairing. In Managed Agents, the Claude API pairs a vault credential with an agent's MCP server using the URL and nothing else. With the Anthropic Terraform provider, which is in beta, the `mcp_server_url` on the `anthropic_beta_vault_credential` has to be the same URL that appears in the agent's `mcp_servers` entry.

She should compare the two values and update `mcp_server_url` to the new address so that they are identical. Keeping the URL in one place in the configuration and referring to it from both resources stops the two from drifting apart on the next move.